# The six categories of the Financial Ratio Calculator Skill, side by side

"Financial Ratio Calculator Skill" is the title of the custom skill named analyzing-financial-statements, which Anthropic keeps in its claude-cookbooks GitHub repository at `skills/custom_skills/analyzing-financial-statements/SKILL.md`. It works from financial statement data and serves investment analysis, covering company performance, profitability, liquidity and valuation. The table compares the six categories it calculates and interprets.

| Category | Measures | Count |
|---|---|---|
| Profitability ratios | ROE, ROA, gross margin, operating margin, net margin | 5 |
| Liquidity ratios | Current ratio, quick ratio, cash ratio | 3 |
| Leverage ratios | Debt-to-equity, interest coverage, debt service coverage | 3 |
| Efficiency ratios | Asset turnover, inventory turnover, receivables turnover | 3 |
| Valuation ratios | P/E, P/B, P/S, EV/EBITDA, PEG | 5 |
| Per-share metrics | EPS, book value per share, dividend per share | 3 |

Profitability and valuation are the two largest groups, with five measures each. The profitability group pairs two returns, ROE (return on equity) and ROA (return on assets), with three margins. The valuation group includes P/E (price-to-earnings), P/B (price-to-book) and P/S (price-to-sales), along with EV/EBITDA and PEG.

Each of the other four groups has three members. All three efficiency ratios are turnover measures, applied to assets, inventory and receivables. Two of the leverage ratios are coverage measures, for interest and for debt service, while the third is debt-to-equity. The per-share group begins with EPS (earnings per share) and adds book value and dividend on the same per-share basis.